**Claude Code started up with no complaints, but my first prompt came back with an API error saying my Foundry variable "must be a Foundry resource name". Did Microsoft Foundry reject my request?**

No request reached Foundry. When `ANTHROPIC_FOUNDRY_RESOURCE` holds a URL or a host name, Claude Code refuses the value before sending anything. The message appears where Claude's reply would have been, not as a startup warning, which is why the launch looked clean:

```text
API Error: ANTHROPIC_FOUNDRY_RESOURCE must be a Foundry resource name (2-64 letters, digits and hyphens, not starting or ending with a hyphen, such as my-resource), not a URL or host name. To use a full URL, set ANTHROPIC_FOUNDRY_BASE_URL instead.
```

Change the variable to the Microsoft Foundry resource name alone, such as `my-resource`, and then restart Claude Code.